Three buttons sit on the settings screen that a car-rental company built for its Slack assistant: save new guidance, erase guidance, and save without touching guidance. The developer needs a request body for each one.

The screen edits a Claude Tag Bundle through Update Bundle in the Claude Tag API, a beta for Claude Enterprise organizations only. The Bundle's `instructions` field covers all three buttons. Sending text replaces the instructions. Leaving the field out changes nothing. An empty string or `null` clears them.

For the erase button, the empty string is the value to send:

```json
{"instructions": ""}
```

Some clients leave a `null` field out of the request. The API would then see an omitted field and keep the old instructions, so the erase button would do nothing.